Whoever manages DNS on your team needs the record well ahead of launch, since DNS changes can take up to 48 hours and publishing a Linked billing app in the Claude Platform OAuth beta can ask for proof of domain control. You don't have to start a submission to get that record. Open the app's page in the Claude Console and set the homepage through the checklist item named **Prove your domain**.